`option.WithHeader("X-Api-Key", otherKey)` in Go no longer substitutes for the client's key under Claude API version `2026-10-21`. The request carries both keys. The same is true of per-request `X-Api-Key` overrides in the Python, TypeScript and PHP SDKs, because the client's own key now travels in `Authorization`. The working forms for Go and Python are these:

```go
client.Messages.New(ctx, params, option.WithAPIKey(otherKey))
```

```python
extra_headers={"Authorization": f"Bearer {other_key}"}
```